**Q: In the sample wording of the NIH/FDA template from Anthropic's clinical-trial-protocol skill, where does quality control begin, and what happens when data are missing?**

The example text in Section 10.1.8 of the template (anthropics/healthcare GitHub repository) has quality control (QC) procedures begin with the data entry system, with data QC checks generated to run on the database. Any missing data or data anomalies are communicated to the site or sites for clarification or resolution. Each clinical site also performs internal quality management of study conduct, data and biological specimen collection, documentation and completion, and an individualized quality management plan describes that site's approach. This wording is a guide to customize as needed.